Privacy settings in Claude's consumer products can be adjusted at any time. Anthropic states this for plans such as Claude Free, Pro and Max, including accounts on those plans that use Claude Code, and says that users maintain full control. The statement accompanies Anthropic's description of how it handles the chats and coding sessions that users allow it to use for improving Claude.